Expert Discernment is an exercise in Claude Academy's AI Fluency Framework Foundations course. You start a new conversation with Claude and ask for three different explanations or analyses of a specific aspect of a topic you know well, such as depth of field in photography or fermentation techniques in cooking. You then evaluate each one using Product Discernment (output quality), Process Discernment (how Claude approached the task) and Performance Discernment (how Claude behaved in the interaction).